Shift swaps at a hospital cafeteria go through a rostering assistant whose custom tool takes nested dates, roles and stations. The developer keeps a few well-formed calls in a test file and wants Claude to see them, for this tool and perhaps for the others in the request.

The Claude API's `input_examples` property is the place. It sits on the tool definition and holds example input objects that show Claude how to call that tool.

Support depends on the kind of tool. User-defined tools such as the shift-swap tool accept it. So do Anthropic-schema client tools, where Anthropic defines the schema and your application runs the call, with three exceptions: `computer_toolset_20260801`, `browser_toolset_20260801` and the wait tool, which returns a 400 error. Server tools, which run on Anthropic's infrastructure and include web search and code execution, don't support it.